Seeing a limit in a listing doesn't mean a Claude workspace can override it. The Rate Limits API's list endpoints may report, for a batch group, a value of 500000 under the type `enqueued_batch_requests`. That type is one of those you can read but can't set, so including it in a Set Workspace Rate Limits request earns a 400 error. The settable types, such as `requests_per_minute` or `tool_uses_per_second`, are treated more leniently when you remove them: each can be cleared with a `null` value on a `batch`, `web_search`, or `model_group` group alike. The set endpoint isn't offered on Claude Platform on AWS.